An amateur football league's stats bot gets a request for match data from a script that Claude wrote, and the developer isn't sure which ID to answer with.

In programmatic tool calling on the Claude API (code execution tool version `code_execution_20260120` or later), each round trip pairs two blocks. The response carries a `tool_use` block with `id`, `name`, `input` and a `caller` whose `type` is the code execution version:

```json
{
  "type": "tool_use",
  "id": "toolu_abc123",
  "name": "query_database",
  "input": { "sql": "<sql>" },
  "caller": { "type": "code_execution_20260120", "tool_id": "srvtoolu_xyz789" }
}
```

She answers in a `user` message whose `tool_use_id` repeats the `toolu_...` value:

```json
{
  "role": "user",
  "content": [
    { "type": "tool_result", "tool_use_id": "toolu_abc123", "content": "[{\"goals\": 3}]" }
  ]
}
```

The `content` is passed back to the running code. Her continuation request also sends the full history, the `container` ID from the paused response and the same `tools` array.